Writing clearly and directly, adding specifics, organizing a prompt with XML tags and supplying examples are four prompting techniques that a learner can study in Claude Academy's "Claude on Google Cloud" course. A five-minute quiz, the third of the course's nine, follows the "Providing examples" lesson and comes before "Introducing tool use". These lessons and the quiz form the "Prompt engineering techniques" module.